Escaping issues in a rule's YAML frontmatter can be avoided by leaving the pattern unquoted, as in `pattern: rm\s+-rf`. That is one of the remedies that the hookify plugin's README lists for a regular expression that fails to match. Another is to begin with a simple pattern and add complexity afterward. A pattern can also be checked outside hookify with a Python one-liner, substituting the real pattern and text:

```bash
python3 -c "import re; print(re.search(r'pattern', 'text'))"
```